**Ticket says "use `AnthropicFoundry`." No other details. What is it, and what do I install?**

`AnthropicFoundry` is the client for calling Claude on Microsoft Foundry from TypeScript. It ships in its own npm package, `@anthropic-ai/foundry-sdk`:

```bash
npm install @anthropic-ai/foundry-sdk
```

Microsoft Foundry is one of several platforms that the Anthropic TypeScript SDK supports through a platform-specific package. Amazon Bedrock, for comparison, uses `@anthropic-ai/bedrock-sdk`, and Claude Models on Google Cloud (Google managed) uses `@anthropic-ai/vertex-sdk`. Your ticket names `AnthropicFoundry`, so the target platform is Microsoft Foundry and the Foundry package is the one to add to the project.